A systems administrator at a logistics firm has been handed the Owner role for Claude Enterprise and a sticky note reading "roll it out." Her to-do list mixes sign-in questions, budget worries and requests from team leads, with no structure.

Claude Academy's course on deploying Claude Enterprise sorts that pile into five decisions, each with a defined scope:

- **Structure & Identity** covers organizations and groups.
- **Access** covers surfaces and connectors.
- **Governance** covers customization.
- **Spend** covers caps and escalation.
- **Visibility** covers measurement and retention.

She can file each item under one heading. "Which directory groups do we use?" goes under Structure & Identity, "Can sales have a connector?" under Access, and "How long is data kept?" under Visibility. Before settling any of the five, she names who owns each one.